Priya has joined a tutoring company as a junior mobile developer and needs the steps, in order, for putting a student into a live video lesson on an Android phone. The partner-built Zoom plugin for Claude, in the anthropics/knowledge-work-plugins GitHub repository, has an Android session join pattern in its Video SDK skill. It is one Kotlin suspend function that fetches a token, initializes the SDK, adds a session listener, joins the session, and then starts video and audio:

```kotlin
suspend fun joinVideoSession(sessionName: String, userName: String) {
  val token = tokenApi.getVideoSdkToken(sessionName, userName)

  val initResult = videoSdk.initialize(initParams)
  check(initResult.isSuccess) { "SDK init failed" }

  videoSdk.addListener(sessionListener)

  val joinResult = videoSdk.joinSession(
    sessionName = sessionName,
    userName = userName,
    token = token
  )
  check(joinResult.isSuccess) { "Join failed" }

  videoHelper.startVideo()
  audioHelper.startAudio()
}
```

The token comes before the join because the join call takes it as an argument, and media comes last because the pattern's notes say to start it after join success.